Exact matching in Claude Code's `strictKnownMarketplaces`, the managed allowlist of plugin marketplace sources, counts optional fields as part of a source's identity. These two objects are different sources:

```json
{ "source": "github", "repo": "acme-corp/plugins" }
{ "source": "github", "repo": "acme-corp/plugins", "ref": "main" }
```

So are these two:

```json
{ "source": "github", "repo": "acme-corp/plugins", "path": ".claude-plugin/marketplace.json" }
{ "source": "github", "repo": "acme-corp/plugins" }
```

Each pair names one repository, but `ref` or `path` is set on one side and undefined on the other, so listing one object doesn't allow its partner.